Watching documentation changes render in real time while Claude edits them takes a live editing session. The user starts one by telling Claude "check out my Mintlify project", after which Claude authenticates and opens a preview. This workflow belongs to the Mintlify plugin, listed in the Claude plugin marketplace on claude.com.